**Live output and a full message from one Java stream**

A command-line assistant may want to print Claude's words immediately and also keep the whole reply afterwards. A single pass over the stream serves both needs in the Anthropic Java SDK. Create a collector before opening the stream, let it see each event ahead of any filtering, and request the result only after all events were consumed, since asking for it from an unfinished stream throws. The collector is `MessageAccumulator`.

```java
MessageAccumulator accumulator = MessageAccumulator.create();
try (StreamResponse<RawMessageStreamEvent> streamResponse = client.messages().createStreaming(params)) {
    streamResponse.stream()
        .peek(accumulator::accumulate) // sees every event
        .flatMap(event -> event.contentBlockDelta().stream())
        .flatMap(deltaEvent -> deltaEvent.delta().text().stream())
        .forEach(textDelta -> System.out.print(textDelta.text()));
}
Message message = accumulator.message(); // after the stream ends
```